# Worked Example: From Five Estimates to One Market Projection

The pitch-deck skill of the Pitch Agent plugin, in Anthropic's anthropics/financial-services repository, has a calculation reference that describes how to verify a consensus, meaning a combined figure drawn from several estimates. Its three examples chain together into a single calculation.

**Step 1: market size.** Five estimates are on hand, and the size consensus spans the full range from minimum to maximum.

```
Sources: $14.9bn, $18.3bn, $21.1bn, $21.2bn, $22.1bn
Consensus: $15-22bn (rounded to nearest $1bn)
```

**Step 2: growth rate.** Estimates of the compound annual growth rate (CAGR) are handled differently. The highest and the lowest are treated as outliers and removed, and the range of the remaining central cluster is kept.

```
Sources: 10.6%, 16.4%, 17.2%, 19.0%, 22.7%
Exclude outliers: 10.6% (low), 22.7% (high)
Central cluster: 16.4%, 17.2%, 19.0%
Consensus: 16-19% or 16-17% (conservative)
```

**Step 3: projection.** The consensus CAGR is applied to the midpoint of the size range, using the reference's projection formula:

```
Future Value = Present Value × (1 + CAGR)^n
```

Present Value is the base-year market size, here the $18.5bn midpoint of $15-22bn. CAGR goes in as a decimal (16.4% = 0.164), and n is the number of years between base and target year, such as 6 for 2024→2030 or 5 for 2025→2030. With the conservative rates and six years of growth:

```
At 16%: 18.5 × (1.16)^6 = $45.1bn
At 17%: 18.5 × (1.17)^6 = $47.5bn
Consensus projection: $45-48bn
```

The same formula checks a single estimate. Growing $22.1bn at 16.4% for 6 years gives 22.1 × 2.488 = $55.0bn.